**Why a repository's install hook stays silent when a cloud session has several repositories**

If dependencies are missing in a Claude Code cloud session that works on several repositories, check where the install step is defined. An Anthropic-hosted environment doesn't load hooks from any repository's `.claude/settings.json` in such a session, and that includes SessionStart hooks, the ones that run when a session starts or resumes. The tool for this case is a setup script, configured in the environment dialog at claude.ai/code: put the install commands there. This limit describes Anthropic-hosted environments; a self-hosted environment is a separate case.